Anthropic's "Seven security projects for defenders to start now," dated December 18, 2026, gives specific advice for routine dependency updates. Teams should pin versions and let a reasonable period pass before adopting a new release, so that a compromised package is not shipped automatically. Before upgrading, they should also run a Software Composition Analysis (SCA) tool, which scans dependencies for known risks.